**`container` in Python: a dictionary holding a `skills` list**

`container` is the Claude Messages API parameter through which a developer specifies Agent Skills, the add-ons that give Claude specialized expertise for work such as document creation. Its `skills` list, written `container.skills`, sets which Skills Claude can use. Every item in the list is an object, as in this Python SDK argument for the Word Skill:

```python
container={
    "skills": [{"type": "anthropic", "skill_id": "docx", "version": "latest"}]
}
```

The same request also has to enable the code execution tool in `tools`.